Dmitri is writing a small viewer that shows a local session as a conversation, read from top to bottom. He needs to know where the exchange itself comes from and whether his code must reverse it so that the opening message appears first.

The Claude Compliance API serves a local session's transcript from its messages endpoint:

```
GET /v1/compliance/apps/sessions/local/{local_session_id}/messages
```

Each request reads the transcript of one local session, the one named by `{local_session_id}`. By default the transcript comes back oldest-first, so the earliest message leads and later ones follow. That default matches the reading order Dmitri wants, and his viewer can show the messages in the order they arrive. The `/messages` suffix is what selects the transcript; the same path without it retrieves the local session itself.